**Adaptive thinking on Amazon Bedrock**

*We run Claude on Amazon Bedrock. Which models give us adaptive thinking, and is it the same set as on the Claude API?*

The set is smaller. On Amazon Bedrock, adaptive thinking, where Claude picks its own reasoning depth for each request, is available through the Messages API on these models:

- Claude Fable 5.1 and Claude Fable 5
- Claude Mythos 5.1 and Claude Mythos 5
- Claude Opus 5.5, Opus 5, Opus 4.8, and Opus 4.7
- Claude Sonnet 5.5 and Claude Sonnet 5
- Claude Haiku 5.5

Amazon Bedrock (bedrock-runtime) is a separate platform entry with its own list. Models such as Claude Opus 5.6, Claude Sonnet 5.6, and Claude Fable 5.2 are listed for adaptive thinking there and not under Amazon Bedrock.